Omni describes itself as having built the best agentic harness for analytics, meaning the software framework in which AI agents carry out analytics work. The company says the harness is tailored for Claude models and powered by them. Omni also says that 99% of its platform's code was written using Claude Code. These claims appear in the listing for Omni's session at Code with Claude.